**Q: Schwab shows "percent of account" as `0.2479` for a position. So that's 24.79% of the account's total value?**

It is 24.79%, but of a different base. The figure is a fraction from 0 to 1 of the account's long securities market value, so `0.2479` means 24.79% of the securities held long, not of the account's total value.

The Schwab read rules in Anthropic's Claude for Financial Advisors plugin tell Claude to carry the fraction as given and never convert it. Claude is also told to put two numbers beside it: the position's market value and the account's long securities market value.